Code with Claude's session page on claude.com about coherence at Claude Code speed describes a talk by the founder behind Elisa, a project that won a Claude Code hackathon. The talk's subject is how to keep Claude Code architecturally coherent when code is being produced at about 10,000 lines per day, written on the page as "~10k lines/day". The page's address ends in `sf-ext-coherence-at-claude-code-speed`.